An architect at a utility company oversees millions of files in a decades-old system that does not use git. Colleagues tell her that nested context files will make Claude Code manage any repository, and she wants to know whether that holds for hers.

It may not. Anthropic's May 14, 2026 article "How Claude Code works in large codebases" recommended hierarchical CLAUDE.md files, with a root file for the big picture and subdirectory files for local conventions, but it attached a caveat. Even that approach breaks down in edge cases. The examples given were codebases with hundreds of thousands of folders and millions of files, and legacy systems on non-git version control.

Her system resembles those examples. Anthropic said it would address such challenges in future installments of its Claude Code at scale series, and for legacy estates it pointed readers to its piece on COBOL modernization.